**Q: I asked Claude a math question through the API with a calculator tool attached and got no number back. The stop reason says `tool_use`. Is that an error?**

It is not an error. A stop reason of `tool_use` means Claude is requesting a tool call instead of giving its final answer. The Claude Cookbook recipe "Using a calculator tool with Claude" (published April 3, 2024; Python SDK, model set to `claude-opus-4-1`) recorded this case: "What is 15910385 divided by 193053?" produced a first response with stop reason `tool_use`. The recipe branches on that value:

```python
if message.stop_reason == "tool_use":
    tool_use = next(block for block in message.content if block.type == "tool_use")
```

Your code then runs the calculator and sends the result back in a second request, whose response carries the answer.